**Q: We have a website chat widget, an Android app, and some queue automation planned for Zoom Contact Center. Where does the Zoom plugin for Claude send each of those?**

Each one has its own rule in the routing guardrail of the `build-zoom-contact-center-app` skill, which is part of the partner-built Zoom plugin in the anthropics/knowledge-work-plugins repository.

Embedding chat or video widgets on a website routes to the platform skill `web/SKILL.md`. Integrating native SDK binaries routes to `android/SKILL.md` for Android or `ios/SKILL.md` for iOS, so your Android app uses the first of those. For Contact Center call-control or queue APIs, the guardrail says to chain with the `rest-api` skill at `../rest-api/SKILL.md`, and that rule covers your queue automation.